# Data-model checklist for Go and C# clients of the Claude Tag API

Teams that copy Claude Tag API data into their own types or database tables can check the model against this list. The API is in beta and is offered to Claude Enterprise organizations only. Go and C# SDK names are given beside the JSON names.

**Open-ended `type` fields**

- [ ] The `type` of a guest policy and of a reply mode is stored as a string.
- [ ] So is the `type` of a setting's source and of a Bundle target.
- [ ] So is the `type` of a credential's authentication and of a domain entry's action.
- [ ] An unrecognized value in any of the six passes through without a failure, because each field might gain values at any time.

**Errors**

- [ ] `error.details.error_code` is a plain string too, since its set of values can grow.
- [ ] The default branch for an unknown code acts on the response's HTTP status.

**Timestamps**

- [ ] `CreatedAt` (`created_at`) is understood as the only list order: newest first, with no alternative sort.
- [ ] A credential's `UpdatedAt` (`updated_at`) isn't read as evidence of a new value. Any request that sends the secret moves it, while other requests that alter nothing write nothing.

**Stored IDs**

- [ ] A saved credential ID is allowed to go stale. It returns `404` once a person replaces the secret in claude.ai.

**Page size**

- [ ] A configurable `Limit` (`limit`) is validated to 1–100, as any list rejects other values with `400`.
- [ ] Leaving it unset is known to give pages of 20.